What Anthropic told a platform about its customers decides how Enterprise Frontier Safeguards (EFS) onboarding begins. If Anthropic said that the customers apply directly, the eligibility list and the matching script are unnecessary, and the platform uses the separate procedure named "Onboard a customer who applies to Anthropic". Without that instruction, the platform checks eligibility itself, creates and marks a user profile, and then waits for Anthropic to approve. Those are steps 1–3 of the standard flow.